**Q: We'd like our own meeting interface in a Windows desktop app built on Zoom's Meeting SDK. I heard there are 13 virtual methods to implement for that. Is that number right?**

Yes. According to the zoom-meeting-sdk-windows skill in the partner-built Zoom plugin (Anthropic's knowledge-work-plugins repository), a Custom UI meeting app involves 13 Custom UI virtual methods, listed in `references/interface-methods.md`.

You also have to choose a rendering approach, either SDK-rendered or self-rendered. The skill's decision guide for that choice is `concepts/custom-ui-vs-raw-data.md`. Its suggested order begins with Custom UI Architecture, which explains how SDK rendering works, then the rendering choice, then the working code in Custom UI Video Rendering, and then the interface methods.